Custom rules capture is the flow that the ip-legal portfolio skill, in Anthropic's claude-for-legal repository, runs when a jurisdiction isn't in its built-in list. It asks four questions:

1. What maintenance events apply (renewal every N years, annual annuities, declarations of use)?
2. What triggers the due date (filing, registration or grant date, national phase entry, or another anniversary)?
3. Is there a grace period, and at what cost?
4. Is a foreign associate or local agent managing this?

The answers are stored under `custom_rules:` and applied to future assets in that jurisdiction.